Which setting wins when a tracing option is given twice? A developer of a public library's catalog assistant runs into the question after exporting new tracing values in his shell and seeing no change. The assistant is a Java program that calls Claude, its client is built with `fromEnv()`, and an old launch script still passes several JVM system properties.

The launch script wins. In the Anthropic Java SDK, three system properties for OpenTelemetry tracing take precedence over the environment variables:

- `anthropic.openTelemetry`
- `anthropic.openTelemetryTracesContentMode`
- `anthropic.openTelemetryTracesMaxContentBytes`

He can edit the property in the script, or remove it so that it no longer overrides the exported value. The environment route has its own condition: a client reads the environment variables only when built with `fromEnv()`, as in `AnthropicOkHttpClient.fromEnv()`.